**Is a Claude Managed Agents session finished for good once its outcome is graded?**

I'm new to this. The grader gave its last verdict on my spreadsheet, and now I have follow-up questions about it. Must I open a fresh session and explain everything again?

**Answer:** You can stay in the same session. In Claude Managed Agents (beta), the final evaluation of an outcome (the end result you described, scored against a rubric) leaves two ways forward. One is to carry on as a conversational session and ask your follow-up questions. The other is to start a new outcome. Either way, the session keeps the history of the earlier outcome.